**Content block types in MCP sampling**

`text`, `image`, `audio`, `tool_use` and `tool_result` are the five `type` values for a content block in a Model Context Protocol (MCP) sampling message. Sampling lets a server request an LLM completion through the client. The blocks are subject to message content constraints. For example, a user message that contains a `tool_result` block MUST contain only tool results, with no text, image or audio beside them. Sampling is deprecated as of protocol version `2026-07-28`, and new implementations SHOULD NOT adopt it.